`anthropic-beta: mcp-tunnels-2026-06-22` is the required header for code that calls Anthropic's tunnel certificate API with a setup token. The API is in beta. In a Claude Enterprise MCP tunnel, it is how the setup component of the tunnel stack adds its certificate authority (CA). Include the header exactly as written in each such call:

```
anthropic-beta: mcp-tunnels-2026-06-22
```